A Claude for Government organization might want Code in Claude Desktop available to a single directory group and off for everyone else. That takes two saves on the Config page: one with the organization selected in the scope bar and the feature off, and one with the group selected and the feature on. Afterward, switch the scope bar back to the organization. The setting that controls which products and features members receive is Product availability.